**Matching model lists on two platforms**

A screenwriting tool ships in two editions, one on Claude Models on Google Cloud (Google managed) and one on Microsoft Foundry (hosted on Anthropic). Both need to condense long brainstorming sessions without making the writer wait, and the developer hopes to maintain a single model menu.

One menu works. Background compaction, which summarizes older messages while the session continues, is a Messages API beta (header `compact-2026-09-04`) on both platforms, and their supported models are identical:

- Claude Fable 5.2, 5.1 and 5
- Claude Mythos 5.2, 5.1 and 5
- Claude Opus 5.6, 5.5, 5, 4.8, 4.7 and 4.6
- Claude Sonnet 5.6, 5.5, 5 and 4.6
- Claude Haiku 5.5

The match covers the Anthropic-hosted form of Microsoft Foundry only. An edition on Microsoft Foundry (hosted on Azure) would need a smaller menu.